The CONTRIBUTING-skills.md template in Anthropic's single-agent-loop-kit repository ties one of its rules for retiring skills to model upgrades. Every time the model is upgraded, each skill owner reruns the with-and-without test for their skills, meaning the comparison of scores with a skill present and with it absent. Skills that no longer help are deleted by their owner. It is the same comparison that a skill must pass before it first goes to review.